An engineer maintains a recipe-scaling app built on Claude and has been pasting response times and tool-call counts into a separate spreadsheet after every test run. She wants those numbers next to the grades, without a clutter of columns she never reads.

The `/claude-api build-eval` workflow, which builds a runnable eval for a Claude-powered app, handles this through its grading step. It offers side-channel metrics, which are per-case measurements other than output quality, such as latency, cost and tool-call count. The ones she picks become `perf_fields` in `_state.json`. They then show as columns in the report (the full viewer) and in hillclimb's status table, used when hill-climbing on the eval to improve the app.

If she picks latency and tool-call count, both appear in those two places. Metrics she leaves unpicked are not shown.